**I heard `output_format` is deprecated. Must I rewrite every Python call that passes a Pydantic model before using Claude Opus 5.6?**

Those calls can stay as they are. When you pass a Pydantic model as `output_format` to `parse()` or `stream()` in the Python SDK, the SDK sends it to the API as `output_config`. It works with no code change and needs no beta header.

The calls to fix are the ones that pass a schema dictionary. In the Python SDK v1.0 and later, giving `output_format` a schema dictionary raises a `TypeError`. For those structured outputs requests, move the value to `output_config.format`, which is the replacement when migrating from Claude Opus 4.5 or Claude Opus 4.1.